The MCP Governance Working Group is the steward of the community values that the Model Context Protocol project has stated. One concrete part of this responsibility concerns the values workshop, which is described in the group's charter as in progress: the group is to land it as a public artefact under `docs/community/`, the directory that also holds the governance documentation the group looks after.